**Reading and withdrawing policy attestations**

*I see `policy_attestations` on the beta user profile type in Python. Can I just use it, or do I need to switch something on? And how would I take an attestation back?*

You need a beta value. As of version 2.18.0 (2026-12-07) of the Anthropic Python SDK, the beta user profiles resource sent no beta value by default, and reading or writing `policy_attestations` required passing `platform-efs-attestation-2026-11-05` yourself. Each value in `policy_attestations` was an object, or null to withdraw it, so null is how you take one back. The eligibility list methods (list, retrieve and download) worked differently: they sent `platform-efs-attestation-2026-11-05` themselves, with nothing extra for you to pass.